**Adding a hostname or beating expiry on an MCP tunnel**

An approaching expiry date and a hostname that the certificate doesn't yet cover call for the same procedure on a Claude Enterprise MCP tunnel with your own certificates. Have your certificate authority (CA) produce a fresh `tls.crt` and `tls.key` that meet the server certificate requirements, and make sure they pass the certificate check. Put the pair on every install, then verify that the proxy picked it up, which happens without restarting. This procedure is called renewing your server certificate.